An operator of a market research tool notices background work on her server that no user requested. An analyst asked an agent to compare competitor reports, and many agents started working in that session.

On a self-hosted Claude Managed Agents server, this is expected behavior of dynamic workflows, a beta feature. A workflow is a script that an agent writes to start many agents and combine their results, and the server executes it in the background as a workflow run.

The agent's multiagent type is the thing to check. An agent of type `multiagent_20261001` has workflows unless its definition turns them off, and it can start a run without being asked. If the research agent shouldn't do this, its owner can turn workflows off in the agent's workflow settings.